`slab/` is a prefix with special handling in an Enterprise Frontier Safeguards (EFS, in beta) customer-owned storage bucket on Amazon S3. The bucket policy denies permanent deletes of object versions under it. A lifecycle rule still deletes old versions under `slab/` and under `media/` after 3 days. The bucket policy also refuses requests that don't use TLS, and further lifecycle rules stop incomplete multipart uploads after 7 days and clear out leftover delete markers.